# Shipping a large reference data set inside a plugin

Mei maintains a plugin for birdwatchers. It includes a 900 KiB JSON list of species and about 700 small text files, one for each region. She wants it in the Claude plugin directory without an extra review step.

Two file limits in the developer portal's validation apply to her plugin folder, the folder that contains `.claude-plugin/plugin.json`. Every file that isn't an image or font should be under 256 KiB, and the plugin should have 512 files or fewer. Going over either limit holds the version for a reviewer, under the finding **Files or downloads the validator couldn’t inspect**.

Mei splits the species list into pieces under 256 KiB and merges the regional files until the total is 512 or fewer. A separate, harder limit also exists: unless every file in the plugin folder is under 5 MiB, validation stops with **Repository too large to validate**.